**Worked example: breaking down an agent task on the Claude API**

For an agent, time to finish (sometimes written TTLT) is best taken over the entire task: all the model calls in the loop and all the gaps between them. That wall-clock time can be approximated as:

> task time = calls × time to first token + output tokens ÷ output speed + everything else

Time to first token is the delay from sending a request until the response starts. Output speed is the number of tokens per second delivered between the first and last token, counting thinking. "Everything else" is time outside the model: tool execution, the network, queues, a compaction, a rate-limit retry, and the application's own processing.

Take an imaginary agent with made-up figures, chosen only to show the arithmetic:

| Term | Illustrative value | Seconds |
|---|---|---|
| Calls × time to first token | 8 × 1.5 s | 12 |
| Output tokens ÷ output speed | 3,000 ÷ 60 per second | 50 |
| Everything else | tools, network, one retry | 18 |
| Total | | 80 |

The equation exposes five ways to reduce the total: make fewer calls, shorten time to first token, produce fewer output tokens, generate faster, or spend less time outside the model. The 3,000 tokens include thinking, displayed or not.

In this example the middle term dominates, so fewer output tokens or faster output are the first things to look at. Removing a quarter of the tokens would predict a saving of 12.5 seconds, while dropping one call would predict 1.5 seconds from the first term. These are estimates for ranking candidates, and a timed run decides whether the saving is real.